Homebrew installs the Claude Code CLI with a cask:

```bash
brew install --cask claude-code
```

Unlike native installations, Homebrew installations of Claude Code do not auto-update. To get the latest features and security fixes, run the upgrade command that matches the cask you installed, either `brew upgrade claude-code` for the `claude-code` cask or `brew upgrade claude-code@latest` for the `claude-code@latest` cask.